A data analyst has been asked to build an inventory spreadsheet of her company's vaults from Terraform output. Before she lays out the columns, she needs to know which details come back for each one.

The `anthropic_beta_vaults` data source in the Anthropic Terraform provider (public beta) returns vaults in a list named `items`. Every entry has six attributes: `id`, `display_name`, `metadata`, `created_at`, `updated_at` and `archived_at`. All six are read-only, so they report values and cannot be set through the data source. This output gives her one row per vault:

```hcl
data "anthropic_beta_vaults" "all" {}

output "inventory" {
  value = [for v in data.anthropic_beta_vaults.all.items : {
    id           = v.id
    display_name = v.display_name
    metadata     = v.metadata
    created_at   = v.created_at
    updated_at   = v.updated_at
    archived_at  = v.archived_at
  }]
}
```

Five of the attributes are strings, while `metadata` is a Map of String.